A high school science teacher, Mr. Adeyemi, has set up several packs of instructions in his Claude app, one for lab handouts and another for quiz formatting. He wonders whether he has to pick the right one before each request, and how he would know which one was applied.

Those packs are Agent Skills, Anthropic's folders of instructions, scripts, and resources that Claude can load when needed. In Claude apps, Claude automatically invokes relevant skills based on the task, and no manual selection is needed. Mr. Adeyemi simply describes the handout he wants.

To check what was used, he can look at Claude's chain of thought, the reasoning shown as it works. Anthropic says skills appear there while Claude is working on the task.